Debugging programmatic tool calling, the Claude API feature in which Claude runs tools from code inside a code execution container (`code_execution_20260120` or later), comes down to four steps:

1. Log every tool call and every result, so the flow can be tracked.
2. Read the `caller` field to confirm that a given call was programmatic.
3. Watch container IDs to verify that containers are being reused properly.
4. Test each tool on its own before turning on programmatic calling.